Ingrid, a developer at a publisher of hiking maps, hopes that one request against the top-level account will return the Claude Enterprise settings of all three company divisions. She pastes the parent organization's ID into her URL.

That plan fails, because the Compliance API's effective organization settings endpoint reads one organization per call, and the parent organization is not a valid target. The UUID in the path has to belong to one of the parent's linked organizations. Ingrid can take each `uuid` from `GET /v1/compliance/organizations` and send one request per division:

```bash
curl --fail-with-body -sS \
  "https://api.anthropic.com/v1/compliance/organizations/91012d09-e48b-438e-a489-1bebfd8fa6f9/settings" \
  -H "x-api-key: $ANTHROPIC_COMPLIANCE_ACCESS_KEY" \
  -H "anthropic-version: 2026-10-21"
```

The general form is `GET https://api.anthropic.com/v1/compliance/organizations/{org_uuid}/settings`. Both headers go on each call, and the Compliance Access Key needs the `read:compliance_org_data` scope.